A real-estate listing checker hit its spending cap partway through several hundred listings. The developer wants to shut the job down and sends the agent a message saying so, but Claude Managed Agents (beta) answers with a 400.

The session is `idle` with `budget_reached`, meaning its budget has been reached. In that state a `user.message` returns 400 until the budget is raised or removed, whatever the message says. Both stopping and continuing workflow runs (executions of a dynamic workflow the agent wrote) are requested through a `user.message`, so both are blocked.

The order is fixed: raise or remove the budget, then send the message asking the agent to stop or continue its runs. When raising it, note that a Managed Agents budget amount is in cents, so "500" is $5.